`feed-reader`, the feed-fetching worker of the Reg Monitor Managed Agent template in Anthropic's claude-for-legal repository, targets the Federal Register by default. That is a free public API and needs no MCP, and the README says it is workable alone for teams that only have free sources. A firm that subscribes to a paid regulatory feed or uses direct agency RSS makes two changes: it adds the endpoints to the feed-reader's web_fetch allowlist, and it adjusts the orchestrator's scan plan.